"Transports and communication" is one of the sections in the Claude Academy course "Model Context Protocol: Advanced Topics", which teaches the Model Context Protocol (MCP). Five lessons belong to it. In the order listed, they are "JSON message types", "The STDIO transport", "The StreamableHTTP transport", "StreamableHTTP in depth", and "State and the StreamableHTTP transport".